The Craft plugin on the Claude Marketplace names task management among the things a user can do directly from Claude, and four of its 24 listed tools are task tools. Their names share the prefix `tasks_` and end in the actions get, add, update and delete:

```
tasks_get
tasks_add
tasks_update
tasks_delete
```